Without a bucket of its own, what can a Claude Platform organization still decide about its stored prompts and responses? It can supply the encryption key itself, as a customer-managed key in place of an Anthropic-managed one. It can also switch off Anthropic Human Review, so that its own team, and not a small, specialized team at Anthropic, reviews Safety Cases (the cases flagged by automated safety monitoring). Both settings apply to Anthropic-managed storage, and the name for the pair is Enterprise Data Controls.